**Allowlisting Anthropic in firewall or conditional access rules**

A developer may run a remote MCP server for Claude behind firewall rules or conditional access policies that admit only allowlisted sources. In that situation Anthropic has to be added to the allowlist, and the developer needs to know which addresses to enter. Those addresses come from Anthropic's list of outbound IP addresses, the network reference for allowlisting Anthropic when building a Claude connector.